Safety Cases in Enterprise Frontier Safeguards (EFS) come with a 7-day response period. On Claude Platform, a customer who holds their own bucket answers the case themselves with a response file. If that customer needs more time, they tell the company that serves them through Claude Platform, and they must do so before the 7-day period ends. The company should make this deadline clear to the customer as part of setup.